Between matches, a sports club's commentary assistant sits idle. When the next match begins, the first reply from the Claude API is slower to start than the ones that follow, even though the long team-history prompt uses prompt caching.

The weak spot is the first request after a quiet spell, and three options address that same gap. Pre-warming gets the prompt's unchanged opening into the cache before the real request. A longer cache duration, also called the TTL, keeps the cached content available for longer. Keep-alives keep the cache alive through the pause.

None of them is free: all three are billed. The developer therefore compares them as alternatives for one problem, taking current durations and prices from the prompt caching documentation and writing each option's cost next to the seconds it saves on that first reply.